**Q: Total beginner with Zoom Apps here. Which official repos should I open first, and where does the SDK package itself live?**

The Zoom plugin for Claude, a partner-built plugin in Anthropic's knowledge-work-plugins repository, keeps a list of official Zoom repositories in `community-repos.md`. For the Zoom Apps SDK it gives `appssdk` (github.com/zoom/appssdk) as the NPM package. Three samples cover a range of levels. `zoomapps-sample-js` is a Hello World Zoom App written in vanilla JavaScript, meaning plain JavaScript without a framework. `zoomapps-workshop-sample` is a getting-started workshop. `zoomapps-advancedsample-react` is an advanced sample built with React. A newcomer would start with the Hello World app or the workshop, and all four repositories sit under github.com/zoom.